Crawling a whole website for broken links takes an SEO agency's TypeScript assistant several minutes. It handles the delay with async tools on the Claude Messages API, marking the crawl call `status: "running"` and declaring the wait tool. A new requirement brings in a beta feature such as server-side `fallbacks`, and the developer wonders whether the running status survives the move.

It does. The TypeScript SDK's beta types include both `status` and the wait tool. Switch the call to `client.beta.messages.create`, send that feature's beta header, and rename the types to `Anthropic.Beta.BetaToolUnion`, `Anthropic.Beta.BetaMessageParam`, `Anthropic.Beta.BetaToolResultBlockParam` and `Anthropic.Beta.BetaContentBlock`:

```typescript
const tools: Anthropic.Beta.BetaToolUnion[] = [
  { type: "wait_20261101", name: "wait", max_wait_seconds: 600 },
];
const messages: Anthropic.Beta.BetaMessageParam[] = [
  { role: "user", content: "Crawl the site and list the broken links." },
];
```

The rest of the program stays the same. The beta call and header serve the added feature, since async tools need neither.